**Briefing: what the owner controls in the plan-payroll chain**

*Subject.* plan-payroll is a skill in Anthropic's Small Business plugin (GitHub repository anthropics/knowledge-work-plugins). It strings together cash-flow-snapshot, which forecasts cash over the payroll window, invoice-chase, which ranks overdue invoices and drafts reminders to close any gap, and payroll-prep, which assembles timesheets, flags every anomaly and stages the run. Between these skills sit gates, points at which the owner has to decide. Three of them concern actions that reach customers or employees.

*Reminders to customers.* invoice-chase is given the size of the cash gap and the date it lands. It hands back overdue invoices in ranked order with a drafted reminder attached to each. Invoices issued through PayPal are queued as PayPal sends, while the remainder are prepared as mail drafts. All of them remain drafts until the owner says send. Approval can be given one reminder at a time or for a batch that the owner names.

*Anomalies in pay.* Every flag that payroll-prep raises is reviewed on its own. The skill forbids collapsing the flags into a single "looks good?" question and gives its reason in a few words: "each one is a person's pay."

*The run.* Submitting payroll is the owner's act, and this holds even when the owner asks the chain to go ahead. With Gusto connected, payroll-prep writes the approved inputs using `update_payroll`, which leaves the run staged in Gusto, and `run_payroll` is never called. Staging is conditional on the connected system having returned a roster and a schedule. Should it report employees yet deliver none, payroll-prep halts the staging path, and the chain closes on the person-by-person run sheet with that outcome stated plainly.